Every time Rashid tweaks a hook for his game studio's build scripts, he quits Claude Code, relaunches it, and explains his task again from the beginning. He assumes configuration is read only at startup.

That habit is unnecessary. A running Claude Code session picks up changes to `settings.json` on its own, after a short file-stability delay. This also covers a settings file, or the project's whole `.claude/` folder, that he creates after the session has already begun. Rashid can save the file, wait briefly, and run `/hooks` to view the active hook configurations.

One version caveat applies. Releases before v2.1.257 didn't detect edits in a `.claude/` folder that was created once the session was underway, so on an older install a brand-new folder is the case where his changes go unnoticed.